**Q: New to MCP here. Does Claude read my Python function to work out how to call it?**

Claude never sees the code. The MCP Python SDK builds a tool definition from your function, and Claude receives that definition. Here is the top of a tool in version 2 of the SDK, where `mcp` is your `MCPServer`:

```python
@mcp.tool(annotations=ToolAnnotations(read_only_hint=True))
async def find_available_rooms(
    day: date, hour: int, people: int = 1
) -> dict[str, Any]:
    """Find rooms that are available for one hour and seat enough people."""
```

The function name becomes the tool's name, and the docstring becomes its description. The type hints supply the types in the input schema, which lists the inputs Claude can send. `day` and `hour` are required because they have no default, while `people` is optional. Claude relies on those three parts to call the tool correctly, so write the name, docstring and type hints with Claude as the reader.